**Does the Java SDK's tool schema check enforce exactly the Claude API's rules?**

*I've been treating a local rejection as the API's final word on my schema.*

Not exactly. In the Anthropic Java SDK, the class-based `addTool()` method on the beta `MessageCreateParams` builder checks the derived JSON schema locally by default. That check resembles the subset of JSON Schema that the Claude API supports, but the two differ. The keywords `pattern` and `default`, for instance, are rejected by the local check, which throws an `IllegalArgumentException`.

A local failure therefore reflects the SDK's own rules. To have the API judge one tool's schema, turn the check off for it, where `GetWeather` is your tool class:

```java
.addTool(GetWeather.class, JsonSchemaLocalValidation.NO)
```